**Where Anthropic's servers are, and how government requests are handled**

Customers of the API, the Console, or a Team or Enterprise plan can look up the location of Anthropic's servers, including whether its models are hosted on EU servers. A different article in the same place presents Anthropic's policy for handling governmental requests for user information. The two articles are published in the Anthropic Privacy Center (privacy.claude.com) under the Commercial Customers collection.